**Q: Which review sites, analysts and news outlets does the competitive-brief skill point Claude toward, and what is each good for?**

The competitive-brief skill in the Marketing plugin of Anthropic's knowledge-work-plugins repository lists these among its secondary sources, meaning third-party material rather than anything from the competitor itself. For customer sentiment themes it names the review sites G2, Capterra, TrustRadius and Product Hunt. For market positioning and category placement it names analyst reports from Gartner, Forrester and IDC. News coverage, from TechCrunch and industry publications, supplies information on funding, partnerships and the narrative around the company.